**Q: We have Claude Design through Claude Enterprise, but my team isn't getting much out of it. What does Anthropic think usually holds teams back?**

Anthropic names two gaps on the page for its webinar "Getting Started with Claude Design". In its view, most teams either don't know when to use Claude Design, or they haven't done the one setup step, which is importing their company's design system. That import is what Anthropic says makes every output follow the company's brand guidelines. The on-demand session addresses both gaps: one part explains where Claude Design beats a general chat tool and where it doesn't, and another shows how to import the design system.